**Our self-hosted Managed Agents container has strict outbound rules, so I take it the agent's web tools are contained too?**

That assumption is wrong. In Claude Managed Agents (beta), a self-hosted environment (`config: {type: "self_hosted"}`) runs `bash`, file operations and code in a container you control, but `web_search` and `web_fetch` run on Anthropic's servers. Self-hosted environments do not limit these two tools, and neither does `unrestricted` networking. The environment's `networking` block, where `allowed_hosts` lives, does not apply to self-hosted environments.

Control the tools on the agent instead. Unless the job needs the web, set `enabled: false` on each tool's `configs` entry in the agent toolset. The `allowed_domains` and `blocked_domains` lists go on that same entry.